**What subject lines will my customers actually see on reminders from the invoice-chase skill?**

That depends on the tone assigned from the customer's payment history. The invoice-chase skill in Anthropic's Small Business plugin has one subject line template per tone, with bracketed placeholders for the invoice number, the amount and the days overdue:

- Gentle, for customers scored `good-payer`: `Quick reminder: Invoice #[N] for $[amount]`
- Neutral, for `occasionally-late`: `Following up: Invoice #[N] — $[amount] past due`
- Firm, for `repeat-late`: `Past due notice: Invoice #[N] — $[amount] ([X] days overdue)`

All three carry the invoice number and the amount. Only the Firm template puts the count of days overdue in the subject line.